Each time Anthropic preserves records outside a customer's key under customer-managed encryption keys (CMEK), an event is produced with a reason code explaining why. Apart from CSAM screening, the preservation happens only on the explicit decision of a human reviewer, and Anthropic's retention policy for commercial data governs it. The event, generated for every instance of preservation, appears in the Compliance API Activity Feed.